**Q: I need very long responses from the Claude API. Do I still have to chain several requests to get around the output cap?**

Usually you don't. The current models, which are Claude Opus 5.5, Claude Sonnet 5.5, Claude Fable 5.1 and Claude Haiku 5.5, accept much larger values for `max_tokens`, the parameter that limits a single response's length. They go up to 128K output tokens, so one request is usually enough and no continuation technique is needed.

Raise `max_tokens` first. In the case where a response on a current model is still cut off, follow up with a new user turn asking Claude to continue. Avoid ending the request with an assistant message (a prefill), since current models return a 400 error for that.